A wedding photographer who is quoting her first multi-day corporate retreat has forty past invoices and doesn't know which ones are fair guides to the price, or how many she needs.

The proposal-builder skill in Anthropic's small-business plugin prices new work from comparable jobs, meaning similar work the owner has already billed. Its pricing method says a good comparable matches on three things: type of work, rough scale and customer type. A two-hour family portrait session fails those tests for her retreat, while a past multi-day event shoot for a business client passes them.

On quantity, the method is direct: two or three comparables is plenty. One is thin but usable if it is close. She does not need all forty invoices, only the few that resemble the retreat.